`policy-only` is a `transport` value for a `managedMcpServers` entry in Claude Desktop on 3P, shown in the in-app configuration window as **Tool permissions only (plugin server)**. Such an entry connects to nothing; it sets the tool policy of a plugin's MCP server. Its `name` must be the server's name exactly as the plugin declares it, and a name matching no plugin server does nothing. The entry takes priority over `orgPluginSettings` for that server. With no `toolPolicy`, as below, the server is left unrestricted.

```json
{ "name": "tickets", "transport": "policy-only" }
```